**My setup script for Claude Managed Agents throws away the whole create-agent response except the ID. Am I losing anything I'll want later?**

Yes, the version. Keep two values from the `POST /v1/agents` response: `agent.id` and `agent.version`.

The ID lets each run reference the agent, the saved configuration of model, system prompt and tools, without recreating it. The version matters because an update that changes the agent creates a new immutable version, and a session started with only the ID string gets the latest one. To name a specific version, you need both values in the session's `agent` field, as in this TypeScript fragment:

```typescript
agent: { type: "agent", id: agent.id, version: agent.version }
```

Managed Agents is in beta, and the SDK sets the `managed-agents-2026-04-01` header on these calls for you.